# User, Connector and Plugin Metrics Compared: Claude Platform Beta Organization Analytics API

Many metric objects in the beta organization Analytics API of the Claude platform share a time frame, a given day, and differ in what they measure and whom they describe. The subject of an object may be a single user, a single connector or a single plugin.

| Object | Subject | Activity covered |
|---|---|---|
| `BetaAnalyticsCoreCodeMetrics` | User | Core Claude Code activity |
| `BetaAnalyticsCoworkMetrics` | User | Cowork |
| `BetaAnalyticsDesignMetrics` | User | Claude Design |
| `BetaAnalyticsOfficeMetrics` | User | Office Agent, broken out by Office product |
| `BetaAnalyticsOfficeProductMetrics` | User | Office Agent, within one Office product |
| `BetaAnalyticsConnectorOfficeMetrics` | Connector | Office Agent, broken out by Office product |
| `BetaAnalyticsConnectorOfficeProductMetrics` | Connector | Office Agent, within one Office product |
| `BetaAnalyticsPluginClaudeCodeMetrics` | Plugin | Claude Code |
| `BetaAnalyticsPluginCoworkMetrics` | Plugin | Cowork |

The Office Agent objects come in matched pairs. For users and for connectors alike, one object breaks the day's activity out by Office product, and a companion with `Product` in its name holds the metrics inside one Office product. The word `Connector` in the name is what separates the connector pair from the user pair.

Cowork appears twice in the table, once per user and once per plugin, and Claude Code does too. The two plugin objects report `distinct_session_plugin_used_count`, the number of distinct sessions in which the plugin was invoked: Claude Code sessions for `BetaAnalyticsPluginClaudeCodeMetrics` and Cowork sessions for `BetaAnalyticsPluginCoworkMetrics`. That field can be null, which happens on aggregated rows where a distinct count cannot be computed.